**Q: I've been polishing my agent's settings for a Claude Code plugin and I'm wondering where the effort pays off. Which frontmatter field matters most?**

The agent-development skill in Anthropic's plugin-dev toolkit singles out `description`, a required field in the agent file's YAML frontmatter, and says of it: "This is the most critical field".

The field defines when Claude should trigger the agent. The skill's reason for ranking it first is that the description is loaded into context whenever the agent is registered, so the harness can decide when to dispatch the agent. The other required fields serve different purposes: `name` is the identifier, `model` selects the model, and `color` is the visual identifier in the UI.